`ApiKey` on the Anthropic C# SDK's `AnthropicClient` has a side effect beyond supplying a Claude API key: once the property is set, the client no longer reads an `ant auth login` profile. This holds even when the assigned value is null. Code that depends on the login profile should therefore leave the property alone.

```csharp
// Can use an `ant auth login` profile:
AnthropicClient profileClient = new();

// Does not read the profile:
AnthropicClient noProfileClient = new() { ApiKey = null };
```